Production AI systems that never received an impact assessment make up the backlog in Anthropic's ai-governance-legal plugin. Claude finds them by reading the model inventory or AI system register that the user provides, listing each system that is in production, and checking whether an assessment exists for it. This cross-reference happens at setup, as directed by the plugin's cold-start-interview skill in the claude-for-legal repository.